**Q: The table of Java types I rely on doesn't list the class I need from Anthropic's SDK, and fetching the SDK source over the network is stalling me. Is there a quick offline lookup?**

Yes, two command-line tools can search the `anthropic-java-core` jar of the Anthropic Java SDK, the client library for the Claude API. To find a class name, list the jar's entries and filter them by a keyword, ignoring case:

```
jar tf <anthropic-java-core jar> | grep -i <term>
```

To see the methods on a class or its builder, point `javap` at the jar and give it the full class name, completing the package path:

```
javap -classpath <jar> com.anthropic.models....
```

Either command is fast enough for locating names while you work. Replace the placeholders with your jar's path and the word you are searching for.